An engineering manager is about to receive a report on risky setting combinations in his team's server software. He has three questions: how he can check each claim, what kind of fix will be suggested, and whether the analysis goes online.

The Configuration Interaction Audit, stage 3 of the attack-surface-analysis skill in the Claude Security plugin for Claude Code, gives Claude an instruction on each point. Every finding must be proved with a recorded trace, so a claim arrives with its evidence. Proposed fixes should reject inconsistent configurations at load, meaning the program refuses a bad combination when it reads its configuration instead of accepting it silently. On network use, the instruction reads: "Never reach out to the internet for any reason."